**Q: I've used the Claude API for a while but never skills. Could someone show a full Python request, including the tool and beta flags?**

Here is the shape used in the Claude Cookbook custom skills tutorial (October 15, 2025). It goes through the beta Messages endpoint, lists skills in `container`, adds the code execution tool and passes three betas:

```python
response = client.beta.messages.create(
    model="claude-sonnet-5-5",
    max_tokens=4096,
    container={"skills": [{"type": "custom", "skill_id": skill_id, "version": "latest"}]},
    tools=[{"type": "code_execution_20250825", "name": "code_execution"}],
    messages=[{"role": "user", "content": prompt}],
    betas=[
        "code-execution-2025-08-25",
        "files-api-2025-04-14",
        "skills-2025-10-02",
    ],
)
```

`skill_id` is the ID that your upload returned, and `claude-sonnet-5-5` is the tutorial's default model. Managing skills is different: `client.skills` is generally available in SDK 2.x and needs no beta header.